**Who picks the model after a safety flag?**

On the Anthropic API, the target of a safety-related model switch is chosen by the API, separately for each kind of flag, and the pinned model is not used in its place. Claude Code made this change in version 2.1.284. It concerns sessions that have an Opus model pinned, whether through `modelOverrides` or through `ANTHROPIC_DEFAULT_OPUS_MODEL`.